An engineer in an oncall-kit channel can get quick answers from the Claude on-call agent. Merge safety is covered by `@Claude what's the state of things — safe to merge?`, history by `@Claude what happened with <service> last week?`, a page by `@Claude why did you page me last night?`, and access by `@Claude what can you access from this channel?`. Thresholds, routing and escalation are in `ONCALL.md`, lessons in newest-first order are in `lessons.md`, and the how and why of the build is in `README.md`. These suggestions close the kit's `ONBOARD.md`.